Moving tool execution onto your own infrastructure does not alter one data handling status of Claude Managed Agents. Every Managed Agents sub-feature shares it, and that includes self-hosted sandboxes, the beta option in which your worker process executes tool calls locally. The shared status is that Managed Agents is not eligible for HIPAA.